**Q: I just cloned anthropics/commerce-agents and found a pricing-promotions skill. What is it for?**

It belongs to the merchant agent, the Claude-based agent that a business's staff use to run the back office, and it lives at `merchant-agent/skills/pricing-promotions/SKILL.md` in Anthropic's repository. The skill covers five kinds of work: price changes within the store's guardrails; rate recommendations drawn from demand or sell-through pace; promotions with a scope, a depth and dates; markdowns for stock or capacity that is not selling; and the margin preview before staging. Staging means holding a merchant write until a person approves it. The skill's description also names two jobs it is not needed for: explaining why revenue moved, and writing promotional copy.